**Certified queries and live sharing in Claude Data**

Claude Data has two features for organizations that build and share dashboards: certified queries and live sharing. Anthropic announced in the Claude changelog that both have left beta and are now generally available.

*Certified queries.* An organization's data team can certify the official queries that it has approved. Once a query is certified, new dashboards can reuse it. Certification is also visible on the dashboard, because any chart built on a certified query carries a badge.

*Live sharing.* This feature determines what a colleague sees on opening a dashboard that someone has shared. With live sharing, people in the same organization see results that come from the sharer's connections, and they see them even if they have no access of their own to the data source behind the dashboard. The scope is limited: live sharing covers just the queries that the dashboard needs.

The two features address different questions. Certification concerns which queries the data team has approved for reuse, while live sharing concerns whose connections supply the results that a viewer sees.

*Requirements.* Both features are offered in Claude Data on Team and Enterprise plans, and they are available on web, desktop, and mobile. They need a data connector, such as a warehouse or a CRM.